**How the Google Cloud (Anthropic managed) URL for Create Workspace is built**

The Claude API's Create Workspace endpoint, which adds a Workspace to an organization, has a longer URL on Google Cloud (Anthropic managed) than on the direct API. It has three parts:

1. The host is `claude.googleapis.com`, where a direct call uses `api.anthropic.com`.
2. A prefix follows the host: `/v1/projects/<Google Cloud project>/locations/global/claudeOrganization/invoke`.
3. The usual path, `/v1/organizations/workspaces`, comes last and is unchanged.

As a result, `/v1/` appears twice in the full URL, once in the prefix and once in the endpoint path.